The owner of a kayak rental shop asks her nephew Sam, a C# hobbyist, for a way to let Claude see temperature and wind for the coming days. Sam has the forecast data but no idea which fields to pass along.

He borrows the output format of `GetForecast`, a tool in the C# weather server from the MCP (Model Context Protocol) tutorial. It returns one string built from `periods`, the forecast periods in the National Weather Service response:

```csharp
return string.Join("\n---\n", periods.Select(period => $"""
        {period.GetProperty("name").GetString()}
        Temperature: {period.GetProperty("temperature").GetInt32()}°F
        Wind: {period.GetProperty("windSpeed").GetString()} {period.GetProperty("windDirection").GetString()}
        Forecast: {period.GetProperty("detailedForecast").GetString()}
        """));
```

Each period begins with its `name`. The `temperature` is read as an integer through `GetInt32()` and labeled in °F, `windSpeed` and `windDirection` share one line, and `detailedForecast` comes last. Three dashes, `"\n---\n"`, separate one period from the next.